A developer running a meal-planning chatbot on Claude Opus 5.6 spots an odd line in a transcript. A user asked how long a month of menus would take to produce, and the model answered with a rough estimate and a comment about how fast it writes. Nothing in the developer's prompt mentions speed.

That information comes from the Claude API. For Claude Opus 5.6, the API adds a short note to the system prompt that tells the model its approximate writing speed, and the model uses that speed to make rough time estimates. Claude Opus 5.6 might mention its speed in a reply, or even repeat the note. The developer can stop searching their own templates for the stray text and should treat the resulting time figures as rough estimates.